**I'm new to RAG. When I paste retrieved text and the user's question into one prompt for Claude, how do I keep the two apart?**

Use XML tags, as the Claude Cookbook's "Retrieval augmented generation" (RAG) guide from July 2024 does in its Python answer-generation prompt. The user's question goes between `<query>` tags, and the retrieved context goes between `<documents>` tags. A sentence before each block says what the block is, and the documents are described as context for answering the query.

```python
prompt = f"""
You have been tasked with helping us to answer the following query:
<query>
{query}
</query>
You have access to the following documents which are meant to provide context as you answer the query:
<documents>
{context}
</documents>
"""
```

This excerpt is the opening of the prompt. Instructions about staying faithful to the context follow the documents.